Instructions and metadata are always part of the package, while scripts and templates are optional extras. Kept on a filesystem, such a package can be reused, and Claude on a supported model like `claude-sonnet-5-6` picks it up automatically whenever a request makes it relevant. This way of extending Claude's functionality in modular units is called Agent Skills, and each package is one Skill.